**What has Linear itself said about the benefit of connecting it to Claude Code?**

Tom Moor, Head of Engineering at Linear, commented on Linear's MCP integration in Anthropic's June 18, 2025 announcement of remote MCP server support in Claude Code. He said that with structured, real-time context from Linear, Claude Code can pull in issue details and project status. In his view, engineers can now stay in flow when moving between planning, writing code and managing issues. He closed with: "Fewer tabs, less copy-paste. Better software, faster."